Monthly board reports at a bakery chain are assembled by a script that sends spreadsheets to Claude through Amazon Bedrock. The developer now wants Claude to run calculations on the numbers and wants to try Anthropic's beta features, while keeping access under the company's AWS account.

Claude Platform on AWS fits this case. It makes the full Anthropic platform reachable through an AWS account: the Messages API, Agent Skills, code execution and beta features. What sets it apart from Bedrock is the operator. On Bedrock, AWS runs the inference stack. On Claude Platform on AWS, Anthropic does, and the models run on Anthropic-managed infrastructure.

The developer calls the Claude API at `aws-external-anthropic.{region}.api.aws` and turns on betas with `anthropic-beta` headers. Some feature limitations apply, so each needed feature should be checked before the script is moved.